When the words **Account managed by AWS** are missing from your Claude Console sidebar, the instructions to follow are "Set up CMEK with AWS KMS". When the words are there, the work is to make an AWS KMS key inside your own AWS account and then attach it to one of your workspaces. That second path is the customer-managed encryption key (CMEK) setup for Claude Platform on AWS.